A data analyst has a small Claude Code plugin whose settings file contains the line `completion_promise: "All tests passing and build successful"`. Her shell script needs only the words, without the label in front or the quotation marks around them.

The plugin-settings skill of the plugin-dev toolkit (anthropics/claude-plugins-official) shows how to read one field from frontmatter, the YAML block between the `---` lines of a `.local.md` file. The frontmatter is extracted first and the field is read from it:

```bash
FRONTMATTER=$(sed -n '/^---$/,/^---$/{ /^---$/d; p; }' "$FILE")

VALUE=$(echo "$FRONTMATTER" | grep '^field:' | sed 's/field: *//' | sed 's/^"\(.*\)"$/\1/')
```

In the second command, `grep` finds the line that starts with the key. The first `sed` strips the key and the spaces after it, and the last `sed` removes surrounding double quotes. She writes `completion_promise` in place of `field` in both spots.